**`betas_disabled` with `switch` set to `off`**

On a `not_requested` line of the Claude Desktop diagnostic report, the reason `betas_disabled` with `switch` `off` means that **Server-side Auto mode checks** is off on this device. That setting has sessions ask the provider behind an LLM gateway to review Auto mode actions. Three causes are possible: you turned it off, Claude Desktop can't read the key's value, or the key isn't set on an earlier Claude Desktop version where the setting is off by default. Turn the setting on for the device. On an earlier version, updating Claude Desktop works instead.